**Q: I've been writing for twenty years and I'm wary of anything that tells me to use AI for everything. Does Claude Academy's AI Fluency for Creative Work course ever say not to use it?**

It does. The course teaches the Delegation-Diligence loop, a way to break down when AI belongs in your creative work and how to apply it. Recognizing the moments to step back and not delegate is part of what it trains. The Delegation half covers Problem Awareness, Platform Awareness and Task Delegation. The Diligence half covers the Creation, Transparency and Deployment checks, which support responsible delegation. The lesson's Decision Memo exercise even takes no AI as its starting position.